**I'm new to AI Producer by OpusClip. My understanding is that I bring my own recording, tell it what edits I want in the chat, and finish up in a preview. Is that right?**

That matches how the Claude marketplace listing for AI Producer by OpusClip describes it. You upload your footage first. In the chat you then direct the edit, and the listing names four things you can direct: cuts, captions, reframing and motion graphics. After that you open the AI Producer preview, where you can either refine the video further or export it. The listing's own wording is: "Upload footage, direct cuts, captions, reframing, and motion graphics, then open the AI Producer preview to refine or export."